A print shop uses Claude for two jobs. The counter quoting tool resends the same long pricing rules every minute or two, while a back-office proofing assistant reuses its checklist roughly every half hour. The developer wants to stop reprocessing that text and wonders whether one setting suits both.

Prompt caching on the Messages API stores a prompt prefix for reuse, and the lifetime should follow how often the prompt comes back. The quoting tool sends its prompt more often than every 5 minutes, so it stays on the default 5-minute cache, which keeps refreshing at no additional charge. The proofing assistant falls between every 5 minutes and every hour, the range where the 1-hour cache works best. That duration costs extra and is requested with `ttl`:

```json
"cache_control": {
  "type": "ephemeral",
  "ttl": "1h"
}
```